**Keeping unconfirmed models out of quotes**

Hours worked out from a model nobody has confirmed are kept off a quote unless the estimator allows them during the run. Where the estimator does allow them, two things go on the internal sheet: the person who said so, and the fact that the model was unconfirmed. In the claude-for-manufacturing plugin, the geometry estimate contract enforces this through `quote-build`, the skill that derives hours, which blocks rung 3 of its hours ladder for any line whose `approval.status` is still `draft`.